An organization developer on Claude Platform can create a personal Developer API key scoped to the whole organization, as an organization admin can, but has to turn to an admin for a service account key. Both roles are also able to make personal keys and legacy workspace keys in the default workspace. The reason is that the default workspace keeps no list of members.